**New to this, so apologies if it's basic. Is IAM the only way for my sandbox worker to sign in when we use Claude through AWS, or is there a key-based option?**

You have both options. On Claude Platform on AWS, the environment worker for a Claude Managed Agents self-hosted sandbox (beta) is the process on your infrastructure that claims sessions and runs tool calls, and it can authenticate in either of these ways:

- AWS IAM, using SigV4.
- An API key generated in the AWS Console.

Pay attention to where the key comes from. The key-based option means a key from the AWS Console. An environment key generated in the Claude Console is a different credential, and it doesn't work on Claude Platform on AWS.